**`x-ratelimit-limit-requests` missing. Alternative?**

*OpenAI SDK, base URL `https://api.anthropic.com/v1/`. Header's absent from every response.*

That's expected. The Claude API's OpenAI SDK compatibility layer, the feature that serves OpenAI SDK calls with Claude models, does not return `x-ratelimit-limit-requests`. It reports the request limit under a shorter name, `x-ratelimit-requests`. Update the header name wherever your code reads it. In this Python snippet, `headers` stands for the response headers your code already has:

```python
request_limit = headers.get("x-ratelimit-requests")
```

The neighboring request headers keep their OpenAI names: `x-ratelimit-remaining-requests` and `x-ratelimit-reset-requests` are both fully supported. The limits themselves follow Anthropic's standard limits for the `/v1/messages` endpoint.